A front-end developer working in Claude Code has been installing packages and rebuilding several JavaScript projects, and the disk is nearly full. Before he lets any tool remove things, he wants to know which kinds of files it targets.

For the Vm Disk Cleanup plugin, the Claude marketplace listing names four categories: caches, temp files, build artifacts and `node_modules`. The listing also says the clearing happens in a phased cleanup, meaning it proceeds in stages. Builds and installed packages are what have been piling up on his disk, so two of the four named categories, build artifacts and `node_modules`, match his problem directly. The listing describes the plugin's purpose as preventing and recovering from disk-full errors in Cowork session VMs and Claude Code environments, and his Claude Code setup is one of those two.